**Q: Coinversa Pulse is crypto-only, right? I care about Nvidia and gold, so I assume it's useless to me.**

That assumption is mistaken. Crypto is a large part of it: the Coinversa Pulse listing in the Claude marketplace names Bitcoin, Ethereum, Solana and hundreds of crypto markets. The same listing also names stocks, specifically the S&P 500, Tesla, Nvidia and Apple, along with gold and oil. Both of the markets you mention are on that list. One condition applies across the board: all of these are covered as they trade on Hyperliquid. When you ask Claude about Nvidia or gold through the plugin, the positions and activity you see are those on Hyperliquid.